A legal assistant is used to seeing a confidentiality banner on everything her department drafts. She notices that the copyright removal notice about to go out lacks one and wonders if it was forgotten.

The omission is intended. According to the `/ip-legal:takedown` skill in Anthropic's ip-legal plugin (repository anthropics/claude-for-legal), an outgoing DMCA notice or counter-notice goes to the service provider's designated agent. It must not carry the header `PRIVILEGED & CONFIDENTIAL — ATTORNEY WORK PRODUCT`. The skill explains that the notice is not privileged, since it is a statement made in a statutory process.

Documents that stay inside the department are treated differently. Internal drafts, pre-send briefs, fair-use analyses and triage memos keep the header, as set by the `## Outputs` section of the plugin config. She leaves the banner on the fair-use analysis and off the notice itself.